**In-Client OAuth for Zoom Apps**

In-Client OAuth authorizes a Zoom App inside Zoom, with no browser redirect. In the Zoom plugin's Zoom Apps SDK OAuth reference, the frontend fetches a `codeChallenge` and `state` from the app's backend, listens for `onAuthorized` so it can post the event's `code` and `state` back, and then calls `zoomSdk.authorize`.

```javascript
const { codeChallenge, state } = await fetch('/api/auth/challenge').then(r => r.json());

zoomSdk.addEventListener('onAuthorized', async (event) => {
  await fetch('/api/auth/token', {
    method: 'POST',
    headers: { 'Content-Type': 'application/json' },
    body: JSON.stringify({ code: event.code, state: event.state })
  });
});

await zoomSdk.authorize({ codeChallenge, state });
```